**Where do model calls go on a server nobody has reconfigured?**

They go to the Claude API. A self-hosted Claude Managed Agents server that keeps its default behavior authenticates those calls with `ANTHROPIC_API_KEY`. It can instead call Amazon Bedrock, Claude Models on Google Cloud (Google managed), Microsoft Foundry, or a model gateway of your own. One setting makes that choice, `inference.provider`, and in the same order its values are `bedrock`, `vertex`, `foundry`, and `gateway`. The default behavior corresponds to the value `anthropic`.